**Worked example: a small team handles a shared Claude API key**

Priya's team uses the Claude API with standard rate limits. A new contractor needed access, so a colleague emailed him the team's API key.

**Spotting the error.** A Claude API key should never be shared, and someone who needs Claude API access should obtain their own. Email is one of the places a key must stay out of, along with public discussions and support tickets. If Priya writes to Anthropic about the incident, she leaves the key out of that message too.

**Revoking.** Priya suspects the key may be compromised, so she revokes it right away. In the Claude Console she opens the API keys page (platform.claude.com/settings/keys), clicks the three horizontal dots beside the key, and chooses "Delete API key."

**Reviewing billing.** Because the organization has standard rate limits, the relevant safeguard is auto-reload on the Billing page (platform.claude.com/spending/billing). It charges the card on file automatically at a chosen threshold to replenish usage credits. Priya considers its limits carefully, as they keep service running and also guard against unexpectedly high usage from leaked keys or coding mistakes.

**Setting a routine.** She schedules rotation on a consistent cycle, choosing every 90 days: new keys are created and old ones deactivated, which minimizes the risk from any compromise.

**Planning for growth.** As the team's keys and secrets multiply, she intends to move them to a Key Management System (KMS), a central encrypted store for secrets. It would let her control who can view or use each key, keep an audit trail of access and changes, and rotate keys easily. Many such systems also integrate with cloud platforms and development tools.